The array sub-keys of `sandbox.network`, such as `allowedDomains`, are merged by Claude Code across settings scopes. As a result, a project's `.claude/settings.json` can add domains to the list in a person's `~/.claude/settings.json`, extending what sandboxed commands may reach. The exception is when Claude Code is ignoring repository entries, in which case the project can't add to the user list.